**Q: How far should I trust `managed_auth_distinct_user_count` from Get Connector Usage in the Claude Enterprise Analytics API for late November 2026?**

Treat early pulls with caution. As of November 20, 2026, `managed_auth_distinct_user_count` and `individual_auth_distinct_user_count` could leave out some users of chats reached by the new session counting rule for Chat and Cowork unified, so both could be lower. Other counts from the connector, skill, and plugin usage endpoints could be higher or lower.

A fix announced as live on November 23, 2026, made the two user counts include most of those users for most organizations. It applied to data for November 19, 2026 (UTC), and later, and did not recount earlier days, so pull the covered days again if you stored them before the fix.